**Q: After moving from Claude Haiku 4.5 to Claude Haiku 5.5, my parser grabs the first piece of the response and it isn't the answer text. I assumed thinking stays off unless I ask for it. Am I wrong?**

You are, for this model. On Claude Haiku 5.5, adaptive thinking is on by default, so a response can begin with thinking blocks, which carry the model's reasoning, ahead of the answer. Anthropic lists this among the changes that can break code written for Claude Haiku 4.5, and a parser that treats the first block as the answer is exposed to it. Adaptive thinking on Claude Haiku 5.5 works with the effort parameter. Manual extended thinking through `budget_tokens` can return a 400 error on this model.